Stream first, status next, history last: that is the order for a C# client that returns to a Claude Managed Agents session (beta) after its event stream ended or threw. Neither lookup should run until the new stream is open, and the user message isn't sent again. With `events` standing for `client.Beta.Sessions.Events`, the three calls are:

```csharp
// 1. new stream
using var stream = await events.WithRawResponse.StreamStreaming(session.ID);
// 2. current status
var status = (await client.Beta.Sessions.Retrieve(session.ID)).Status;
// 3. past events
var history = (await events.List(session.ID)).Paginate();
```